**My teammate's `helper.conf` has no `daemon_mode` line. Is it broken, and which settings matter for Claude?**

It isn't broken. spiffe-helper, the utility that fetches a JWT-SVID (SPIRE's signed identity token) and refetches it before expiry, already runs in daemon mode by default. Writing `daemon_mode = true` only makes that explicit.

For Workload Identity Federation with the Claude API, check two things. First, `agent_address` should point at the SPIRE Agent socket. Second, `jwt_svids` should request a token whose audience is `https://api.anthropic.com` and name the file to write, which lands under `cert_dir`.

```text helper.conf
agent_address = "/run/spire/sockets/agent.sock"
cert_dir      = "/var/run/secrets/anthropic.com"
daemon_mode   = true

jwt_svids = [{
    jwt_audience       = "https://api.anthropic.com"
    jwt_svid_file_name = "token"
}]
```